A student halfway through a programming course asks her career adviser what people will still be needed for if AI does the building. The adviser looks for a clear statement about the division of labor.

Anthropic's 2026 Agentic Coding Trends Report closes its foreword with one. According to the report, the patterns emerging in 2026 suggest that software development is evolving toward a model where human expertise focuses on defining the problems worth solving, while AI handles the tactical work of implementation. This fits Anthropic's prediction that engineers would increasingly direct systems of AI agents and concentrate on architecture and strategy.

The adviser can describe the split plainly: people decide what deserves solving, and AI carries out the implementation. The report says the patterns "suggest" this direction, and it presents its predictions as a framework rather than as certainties.